Naming the primary thread in the `session_thread_id` of a `user.interrupt` does not shield open workflow runs from the rules for a session-level interrupt. In a Claude Managed Agents (beta) session with dynamic workflows on, an interrupt addressed to the primary thread handles open runs and their threads exactly as an interrupt with no `session_thread_id` does. A workflow run is the mechanism an agent starts for work with many pieces, and it has threads of its own.